**Q: We have a mix of Node and Bun installs around. Which versions can run `srt-proxy`, and what happens on an old Bun?**

`srt-proxy`, from Anthropic's Sandbox Runtime, needs Node 22.12 or later, or Bun 1.4 or later. With `--parent-proxy`, the Bun minimum is 1.4.4. A Bun older than 1.4 cannot take a handed listening socket and cannot terminate TLS in-process.

What an older Bun does depends on the flags. Given `--ca-fd`, which supplies the TLS-termination CA, the proxy refuses to start, exits with code 2 and writes this to stderr:

```
srt proxy: tlsTerminate needs Node, or Bun 1.4 or later (this is Bun <version>)
```

Without `--ca-fd`, on a loopback `--listen` address, it does run, but it serves plain HTTP only and refuses every CONNECT.